A developer at an online bookshop is writing a Rust service that needs a short summary for each title in the catalogue. Nobody is waiting on screen for the text, so she wants to hand Claude the whole pile, check on it later and collect the answers.

The Message Batches API fits this job: it accepts a collection of requests as one batch, which can take up to 24 hours. In the Claude API Rust SDK, it is reached from the client through `client.messages().batches()`.

```rust
let batches = client.messages().batches();
```

That handle has a method for each step of her workflow. `create` submits the requests, `retrieve` fetches the batch again so she can read its processing status, `results` reads the outcomes, and `cancel` cancels the batch. She passes `&batch.id` to the last three, as in `batches.retrieve(&batch.id).await?`.